Approval and eligibility are the two gates on a Claude Platform beta that opened on December 17, 2026. A company had to be approved before it could make the offer, and it could make that offer only to those of its own customers who were eligible. What such a company was able to offer is Enterprise Frontier Safeguards, also written EFS. Offering it to customers was released as a beta capability.